**Q: In a `k12-lesson-plan-creation` package, where does the teacher's script go relative to what the students read? And what prints for a task done out loud?**

The output contract for this skill, in Anthropic's repository anthropics/k12-teacher-skills, keeps the two apart. A student page shows only the student-facing wording of a task, so an oral or teacher-led task prints nothing there. The teacher's script belongs in the lesson plan, where it sits beside the exact prompt students will see. Instead of quoting that prompt a second time, the script points to it, with a line such as "read the story in the box aloud". The plan's prompt and the student page use identical wording for the task.